**`GET /pages/{id}/properties/{property_id}`**

`GET /pages/{id}/properties/{property_id}` is a paginated Notion API endpoint that retrieves the value of a single property on a page. According to the notion-api skill in anthropics/claude-tag-plugins, it is needed for large values: a `rich_text` or `title` property with more than 25 items, a `relation` with more than 25 references, a `people` property with more than 25, and the full results of a `rollup`.